**Q: Just rewrote the function that builds our Claude batch requests. What's a cheap sanity check before launching 80,000 of them?**

Take one request from the new function and send it to the Messages API as a dry run. Testing a single request of the same shape this way helps you avoid validation errors once the full set goes to the Message Batches API for asynchronous processing.

Next, review the `model` value on every request in the batch, not just on the sample you tested. All of them must name a model that the Message Batches API supports. If your function picks models per item, one sample won't cover every choice it can make.